**Can someone walk me through what buying something via Claude Duet looks like, start to finish?**

Paying with Link, Stripe's digital wallet, takes four steps:

1. Ask Claude Duet for what you need, such as "Reorder ink for the office printer."
2. Claude Duet finds the item and asks you to approve the purchase.
3. Create or sign in to your Link account in the Link mobile app or at app.link.com, then approve the Spend Request, which is the approval request for the purchase.
4. Claude Duet pays with a one-time card scoped to the merchant and amount.

A business may still decline or block checkout after you approve. Link works only in Claude Duet, a research preview for Pro and Max plans in the US, with a US payment method.